**Managed Agents session keeps thinking. How do I kill it?**

You can't. On Claude Managed Agents, thinking (the reasoning that Claude does before it answers) is always on, and turning it off is not available. If you want the agent to be faster or cheaper, lower effort on the agent's model.

Only the Messages API lets you turn off thinking. There you set `thinking.type` to the value that the model accepts: `"disabled"` on a model such as Claude Haiku 5.5, or `"between_tools"` on Claude Sonnet 5.5, each at `high` effort or lower. Many models accept neither value, so the Messages API option also depends on the model that you call.